**Q: The wait tool seems brand new. What beta header unlocks it? I'm combining it with memory, bash and web search.**

None, and the rest of your list is header-free too. On the Claude API these client tools, which your application executes, need no beta header:

- wait tool, `wait_20261101`, part of async tools
- memory tool, `memory_20250818`
- bash tool, `bash_20250124`

The same is true of four server tools that run on Anthropic's infrastructure: web search, web fetch, code execution and tool search.

The absence of a header doesn't mean every model accepts every tool. Model support varies by tool and by tool version, so confirm that your model is among those listed for the wait tool under async tools.